Code that converts a Claude Enterprise member's running spend with an integer parser can fail on a value like `"31402.5"`, because the figure is in minor currency units yet might include a fraction. The same figure might drop to `"0"` during a temporary gap in the spend reading, so it is suited to informing an admin and not to transactional use. It covers everything that the member has accrued since the start of the current `period`, and the Spend Limits API exposes it as `period_to_date_spend`.